Samantha Garrett, who heads Canva's internal AI Solutions team, reflected on the pace of AI adoption in Anthropic's customer story about Canva's use of Claude: "Never before have we seen new technologies adopted so quickly and integrated so meaningfully as part of the day-to-day." She advised encouraging teams to experiment and learn as they go, rather than waiting for all the answers, in a space that is changing so quickly.